**Reading a point that Claude returns for an image**

Suppose Claude, asked through the Claude API to locate two UI elements, reports one at `(40, 30)` and another at `(40, 600)`. The second element lies lower in the picture, because a larger y means farther down. A larger x would mean farther right, and a point close to `(0, 0)` sits near the upper-left corner. Claude's coordinates behave this way because they follow the standard image convention.